Out of habit, a developer building a podcast-editing assistant made the private key file readable only by its owner. The proxy container then quit with this error:

```
open /data/tls.key: permission denied
```

The container is the proxy for MCP tunnels on Claude Platform (research preview), which sits between the tunnel and the upstream MCP server holding the editing tools. It runs as a non-root user. With the TLS key at mode `0600`, the proxy cannot open the file, so it exits.

Changing the file's mode fixes the failure:

```bash
chmod 644 data/tls.key
```

The path in the error, `/data/tls.key`, and the path in the command, `data/tls.key`, refer to the same key. Start the proxy again once the mode is `644`.